Claude Code has four ways to check on parallel work, and each matches one approach. `claude agents` opens agent view (a research preview) for background sessions. Typing `@` and the first letter of a name shows the status of a named background subagent in the current session. `/tasks` covers anything running in the background of the current session. `/workflows` reports on dynamic workflows, which are scripts that run many subagents and cross-check their results.